Argument placeholders can affect dollar amounts in a custom skill's instructions. Claude Desktop on third-party (3P) and Claude Code can both treat the `$5` in an amount like `$5,000`, written below the frontmatter in `SKILL.md`, as such a placeholder. The `$5` can then become a word that someone types after selecting the skill with `/`, either in the app's message box or at the Claude Code prompt. Writing `\$5,000` or `USD 5,000` avoids the substitution.